**Q: Can anyone open a PR against the MCP spec repo?**

No. On the Model Context Protocol specification repository, pull requests are opened by Members, the established contributors who have been sponsored and admitted to the project's GitHub organization. That restriction is specific to the specification repository. Every other MCP repository sets its own pull request rules, and you will find them in that repository's contributing guide, so read it before you submit. If you are not a Member yet, issues and group meetings are open to all, and taking part in them makes you a Contributor.